An animal shelter's app writes adoption bios with the Claude API, and a shared request helper nudges the wording toward variety on every call. The developer is about to move to API version `2026-10-21` and wonders which Claude model will let that helper stay as it is.

None will. `temperature`, `top_p` and `top_k` are the sampling parameters, and the API version decides first whether a request may carry them. Under `2026-10-21`, no model accepts any of the three, and a request that includes even one gets a 400 error. Swapping models or toggling thinking changes nothing, because the rule covers all models.

The migration step is to delete all three fields from the helper. Rules that vary by model, such as a 0–1 `temperature` on Claude Sonnet 4.6 without thinking, belong to API version `2023-06-01`.